**Forcefully ending a query that is still running**

Sometimes an application has to stop an agent's query before it finishes. Release 0.2.15 of the TypeScript Claude Agent SDK, the same release that brought notification hook support, gave developers a method for forceful termination of running queries. It was placed on the Query interface under the name `close()`.